**Two help desks, two model choices: a ticket routing comparison**

An online shop and a vendor of laboratory instruments both want Claude to sort incoming support tickets. The task is the same for both: Claude reads the text of a ticket and places it in one of a set of categories defined in advance. Those categories can reflect the type of issue, its urgency, the expertise needed to resolve it, or some other relevant factor. The two companies differ in how they weigh the three things that drive model choice, which are cost, accuracy, and response time.

*The shop.* Tickets arrive in large numbers, and each one is easy to read: a late parcel, a return, a complaint. Only a few categories exist. Claude Haiku 5.5, called in the Claude API with the model ID `claude-haiku-5-5`, fits this workload because no current Claude model is faster or more cost-effective. The shop also sets effort to `low`, which in the Python SDK is written `output_config={"effort": "low"}`. At that setting Claude Haiku 5.5 handles simple, high-volume requests, and classification is one of them.

*The instrument vendor.* Here the categories map to specialist teams, there are many of them, and telling one fault from another takes technical knowledge. The vendor checks its situation against the conditions under which the larger Sonnet model becomes an option:

- the classification requires deep subject matter expertise;
- the number of intent categories is large;
- the decision involves complex reasoning.

The vendor meets at least the first two conditions, so it may opt for Sonnet. The shop meets none of them and stays with Claude Haiku 5.5 at `low` effort.